Amara consults for two clients, a general store and a tour operator, and wants a working demo close to each business. Anthropic's commerce-agents repository has a vertical for both, each with a customer storefront and a staff portal, and each built on a fictional company.

`examples/retail/` is ACME. Its storefront shows search, comparison, plans, cart, checkout and memory over the built-in components. Its portal shows a digest, staged restocks and listing fixes, and an analysis delegate that works over a SQL view.

`examples/travel/` is ACME Travel. Its storefront shows date-bound inventory and a `present_itinerary` extension, and its portal shows an occupancy calendar and date-window rate moves.

```bash
python scripts/run_demo.py retail
```

Adding `--merchant` starts the portal instead of the storefront, and `--all` starts both.